`inference_geo: "global"` is the default inference geography on Claude Platform on AWS, and it uses standard pricing. The alternative value `inference_geo: "us"` applies a 1.1x pricing multiplier for Claude 4.6 and later models. In dollar terms, usage of one of those models that is rated at $10.00 under the default is rated at $11.00 with the `"us"` value.